# Questions and answers: the lawyer's role in Renewal Watcher

Renewal Watcher is Anthropic's Claude Managed Agent template, in the anthropics/claude-for-legal repository, for tracking contract renewals against a team's playbook. Its README leaves several decisions to lawyers.

**Does the agent decide whether a contract is cancelled?**
No. It recommends an action. Whether to cancel, renegotiate or let a renewal run is a lawyer's decision.

**Is a flagged deviation necessarily a problem?**
Escalation routing follows the escalation matrix that the team has configured, and it does not make the escalation judgment. A term flagged as a playbook deviation may still be acceptable in context, while a term that drew no flag may still need attention. In the README's words, "The matrix is a router, not a reviewer."

**Can a computed cancel-by date be acted on directly?**
A licensed attorney verifies it first, against the signed agreement and any amendments, before it is relied on for a termination or renewal decision.

**Why might the date be wrong?**
Cancel-by dates and renewal terms come from metadata in the CLM (contract lifecycle management system), which drifts from the executed documents. An amendment can be signed without being re-ingested, an effective date can differ from the signature date, and auto-renewal mechanics are sometimes mis-tagged.

**What should the general counsel review during setup?**
The template's `agent.yaml` contains a headless append that instructs the agent to prepend the work-product header from the team's playbook. The README says to verify the header language with the GC before turning this on.